**Q: `channels:join` on the Claude app worries me. Could it let itself into our private channels?**

It can't join private channels that way. The `channels:join` scope lets the Claude Slack app add itself to a public channel in three situations: a member selects one of its suggested-channel buttons, a member approves a message Claude drafted in a direct message for that channel, or the channel's name matches an auto-join channel pattern that an admin set. An auto-join pattern is a naming rule that makes Claude join a matching public channel when it's created or renamed.